A coding assistant built on Claude Sonnet 4.6 passes each full response back into the conversation, reasoning included. The developer assumed old reasoning would be discarded, yet long sessions fill up faster than the visible text explains.

That reasoning lives in thinking blocks, and whether earlier ones stay depends on the model. The Claude API keeps thinking blocks from previous assistant turns by default on:

- Claude Opus 4.5 and later Opus models
- Claude Sonnet 4.6 and later Sonnet models
- Claude Haiku 5.5
- Claude Fable 5.2, Claude Fable 5.1, and Claude Fable 5
- Claude Mythos 5.2, Claude Mythos 5.1, Claude Mythos 5, and Claude Mythos Preview

On these models the kept blocks count toward the context window, the text Claude can reference, like any other input tokens. His capacity planning should include them, or he can override the default with thinking block clearing.